**Allow Auto mode** (`autoModeEnabled`) is the Claude Desktop on 3P setting that, when turned off, removes Auto mode from both the Claude tab and the Code tab. The removal takes effect once each user quits and reopens Claude Desktop. Administrators of Amazon Bedrock deployments should turn it off if the provider doesn't review actions for a model their users need by February 16, 2027, when Claude Code's built-in safety check ends.